A Verification Portal enrollment link, which you create through the Claude API for an end customer's user profile, can be opened more than once until it expires. Every create call, such as `POST /v1/user_profiles/{id}/action_urls`, returns a fresh link, so you replace an expired one by calling again. Creating a new link doesn't cancel the links you created earlier.